A header-generating command for Claude Code v2.1.341 or later can be configured in user settings (`~/.claude/settings.json`) or in the managed settings an organization deploys, and none is configured by default. The user-level value has no effect once managed settings set `ANTHROPIC_CUSTOM_HEADERS`. Server-managed settings lose to a command that sits beside the gateway URL key `forceLoginGatewayUrl` in one managed settings file or MDM policy. Write the shell command line or absolute executable path under `customHeadersHelper`:

```json
{
  "customHeadersHelper": "/usr/local/bin/gateway-headers.sh"
}
```